**Our company has two Anthropic organizations. After the first one stops using its S3 bucket for EFS, can I count on handing the same bucket setup to the second?**

Don't plan on it. Once any workspace has used a customer-owned storage bucket with Enterprise Frontier Safeguards (EFS, in beta), treat three things as tied to that workspace's organization: the bucket name, the KMS key, and the IAM roles. The trigger is that a workspace has used the bucket, so keep this in mind even while you retire it by detaching it and deleting its External Storage, Anthropic's record of the bucket.

That delete also removes nothing from the bucket. Transcripts, Safety Cases, and your team's responses can still be there, readable by anyone with access to the bucket and its key.